**Getting MCP servers working in a Claude Code dev container**

*Our team uses a few MCP tools with Claude Code, some local and some hosted. What's the right way to have them available once everyone is inside the dev container?*

Define the MCP (Model Context Protocol) servers at project scope, in a `.mcp.json` file at the root of the repository. That way they're checked in next to your dev container configuration.

Each kind of server needs one more step. Local stdio servers may rely on binaries, so install those binaries in your Dockerfile. Remote servers have to be reachable from the container, so add their domains to your network allowlist.